# Timeline: what happens after a BYOS recording is deleted in the Zoom portal

With Bring Your Own Storage (BYOS), Zoom Video SDK cloud recordings are saved to the customer's Amazon S3 bucket. Each recording consists of two parts. Zoom holds the metadata, which is handled through Zoom APIs or the web portal, while the recording files sit in the customer's bucket under the control of the customer or AWS. The web portal touches only the first part, and the BYOS guide in the Zoom plugin for Claude describes the consequences.

**At the moment of deletion.** Deleting the recording in the portal removes its metadata. The files in S3 are left where they are.

**Within 30 days.** The metadata can still be recovered from the trash. Restoring it re-enables playback.

**After 30 days.** The metadata is permanently deleted, so the recording can no longer be played in the portal. The files, however, are still in the S3 bucket.

Because the portal cannot act on S3 files, the guide recommends using APIs for full control over BYOS recordings. The Video SDK Cloud Recording APIs are the ones that manage, play and download them.

Deleting a storage location, meaning a bucket registered with BYOS, follows its own rule. An account may have several storage locations, of which exactly one is the default, switched through the ellipsis menu. If only one location exists, it cannot be deleted until another has been added.